# Decision Guide: What to Do with Each Custom Tool Call in Claude Managed Agents

A Python client for Claude Managed Agents (beta) runs custom tools itself. Each `agent.custom_tool_use` event gives it the tool in `name`, the arguments in `input`, and a verdict in `evaluated_permission`. Read the verdict, then follow the matching row.

| `evaluated_permission` | Send `user.tool_confirmation`? | Run the tool? | Send `user.custom_tool_result`? |
|---|---|---|---|
| `allow` | No | Yes | Yes |
| `ask`, approved | Yes, first, with `"result": "allow"` | Yes, after confirming | Yes |
| `ask`, refused | Yes, with `"result": "deny"` | No | No |
| `deny` | No | No | No; the server answers the call |

**Which call are you answering?** Always `event.id`. For an allowed call, put it in `custom_tool_use_id` on the result. For an `ask` call, the confirmation has the shape `{"type": "user.tool_confirmation", "tool_use_id": event.id, "result": "allow"}`, or the same with `"deny"`.

**Is a basic streaming loop enough?** A plain `for event in stream` loop that implements this table covers the normal path only. Consider what it leaves open:

- Dropped streams and restarts are not handled.
- One tool error or one failed send halts it.
- An approved tool still executes even when an interrupt closed the call before the tool began, for instance while a person was deciding.

For a client that real users depend on, where a call can need approval or take over 325 seconds, use a more robust loop that tracks each call's state from the session's own events, reconnects, and retries failed sends. Permission policies on custom tools first appear in `anthropic` 2.19.0.